A historical society has agents partway through cataloging several boxes of scanned photographs. One morning, an attempt to start another batch is refused with a 400, and a volunteer developer wonders whether the batches already underway must be rebuilt.

The batches are Claude Managed Agents sessions with async tools (beta, header `managed-agents-2026-04-01`), and the refusal reads `is not available for this session`, with code `async_tools_unsupported`. One cause of that error is that Anthropic has stopped offering async tools. If Anthropic stops offering them for new sessions, existing sessions keep them, so the batches in progress don't lose async tools for that reason.

Only the new batch needs attention. The developer can create it with the `async_tools` field omitted, or contact support. The same message also appears when Anthropic doesn't offer async tools to the caller or for that session's configuration.